Joining a Claude workspace's overrides to the organization's full list of rate limits calls for a value that appears in both Rate Limits API responses. Anthropic's example responses contain two. For "Claude Opus 4.x", the string `rlg_01Kd5wMv8nSq2LcXy6tRfJ4b` identifies the group on both sides, in the field `group.id`. The string `rlt_016qriyigbdebqkzhMujdHkX` also occurs on both sides but under different names: the organization entry calls it `id`, and the workspace entry calls it `rate_limit_id`.